`The response above may be incomplete.` is a notice Claude Code appends when a streaming request fails while the response is still in progress. It applies once Claude has completed a block of text or a tool call, or has started one after finishing its thinking. Claude Code keeps the completed output instead of discarding the turn, since re-sending the request could run the same tool calls twice. The sentence before the notice names the cause, for example:

```text
API Error: Connection lost mid-response. The response above may be incomplete.
```